**My token script for a Claude Code marketplace sometimes stalls. Does the plugin just download without auth when that happens?**

No, the download doesn't happen at all. A `headersHelper` is the command whose JSON output Claude Code sends as HTTP headers for a plugin archive download. If that command exits non-zero, runs past 10 seconds, or prints anything other than a JSON object of string values, Claude Code skips the fetch or download that the command was run for. There is no unauthenticated fallback attempt.

Your script therefore has to finish within 10 seconds, exit 0, and print an object like this one on stdout:

```json
{"Authorization": "Bearer eyJhbGciOiJSUzI1NiJ9"}
```

Values that aren't strings, or output that isn't one JSON object, count as a failure too.